**Handling the case where Claude produces no executable SQL**

A retry loop for natural-language-to-SQL conversion can run out of attempts, and the calling code must be able to tell. In "Text to SQL with Claude," a Python guide in the Claude Cookbook dated September 23, 2024, exhaustion is signaled by a pair of `None` values at the end of the function:

```python
print("Maximum attempts reached. Could not generate a valid SQL query.")
return None, None
```

The function is `generate_prompt_with_self_improvement`, whose `max_attempts` parameter defaults to 3. Callers unpack it with `final_sql, result = generate_prompt_with_self_improvement(user_query)` and guard the output with `if final_sql:`, showing the SQL and its result only when a valid query came back.